The bucket that a data engineer watches has stopped receiving content from one workspace. Her teammates all insist that they never touched the storage settings.

They may be telling the truth. The Claude Compliance API records `platform_workspace_external_storage_detached` whenever External Storage is detached from a workspace, and there is more than one way that happens. An update can clear the workspace's storage, an update can change it, or someone can archive the workspace, which also detaches it.

To investigate, she queries `GET /v1/compliance/activities` with `activity_types[]=platform_workspace_external_storage_detached`. The record's `external_storage_id` gives the tagged ID of the External Storage that was detached, and `workspace_id` names the workspace. The `actor` shows who caused it. Adding `platform_workspace_archived` to the type filter lets her check whether an archive of the same workspace explains the detach.